Shoppers stuck halfway through building a wardrobe chat with a flat-pack furniture helper. Its developer calls the Messages API on Amazon Bedrock and hoped to use a Sonnet or Haiku model that works out the assembly mistake carefully, then relaxes for "which screw next" questions.

Switching effort mid-chat is per-message effort, done with an empty `system` message and the `mid-conversation-output-config-2026-07-01` beta header. Amazon Bedrock, as distinct from Amazon Bedrock (`bedrock-runtime`), has the shortest list of any platform: Claude Fable 5.1, Claude Mythos 5.1 and Claude Opus 5.5, all in beta. No Sonnet or Haiku model is on it, and models without support return a 400 error reading `Extra inputs are not permitted` on Amazon Bedrock.

The helper can adopt one of those three. Otherwise it changes route: `bedrock-runtime` lists Claude Sonnet 5.6, and Claude Platform on AWS lists Claude Sonnet 5.6, Sonnet 5.5 and Haiku 5.5.